**The evaluation framework of the `/vendor-review` skill**

Anthropic's GitHub repository anthropics/knowledge-work-plugins contains an Operations plugin, and one of its skills, `/vendor-review`, gives a structured evaluation of a vendor. The analysis covers cost, risk, performance and fit, and it closes with a recommendation. The user types the command followed by a vendor name or proposal, as the argument hint "<vendor name or proposal>" indicates:

```
/vendor-review $ARGUMENTS
```

The skill's description names four occasions for it: reviewing a new vendor proposal, deciding whether to renew or replace a contract, comparing two vendors side-by-side, and building a total cost of ownership (TCO) breakdown and negotiation points before procurement sign-off.

*Cost.* The framework treats cost as total cost of ownership, "not just license fees". That figure takes in implementation and migration, training and onboarding, and ongoing support and maintenance. It also includes the price of leaving, which the skill calls exit costs and illustrates with data migration and contract termination.

*Risk.* Five areas are examined: the vendor's financial stability, its security and compliance posture, concentration risk (dependency on a single vendor), contract lock-in and exit terms, and business continuity and disaster recovery.

*Performance.* The framework lists five metrics. They are compliance with service level agreements (SLAs), support response times, uptime and reliability, feature delivery cadence, and customer satisfaction.

Leaving a vendor appears under two headings of the framework: as exit costs in the cost analysis, and as lock-in and exit terms in the risk assessment.